**Q: I have `disableAllHooks` set to true in my user settings. Am I safe from hooks when I run `claude -p` in someone else's repository?**

No. The repository's project settings take precedence over your user settings, so the repository can set `disableAllHooks` back to `false`. Claude Code also uses settings-file hooks in a `claude -p` session even when you never trusted the folder. To turn hooks off for a single run, pass the setting on the command line:

```bash
claude -p "Review this repo" --settings '{"disableAllHooks": true}'
```

This option covers hooks for that run. To keep Claude Code from reading the project's settings files and `.mcp.json` altogether, use `--setting-sources user`.